**Developer setup for workload authorization grants, step by step**

WAG, short for workload authorization grants, is a beta part of agent identity in self-hosted Claude Managed Agents that gets each agent an OAuth access token for a protected MCP server. The agent's developer does the agent-side work and repeats it for every agent that calls the server. The order is fixed:

1. Declare the MCP server on the agent.
2. Have the authorization server allow the agent.
3. Create a vault and add a `wag` credential.
4. Check the response to the credential request.